**Passing information to Claude from a hook without a chat message**

A Claude Code hook, which is a handler that runs automatically at a lifecycle event, can give Claude text that never shows up as a message in the chat interface. The text lands in the conversation where the hook ran, enclosed in a system reminder, and Claude takes it in when the next model request goes out. The hook supplies this string through the JSON output field named `additionalContext`.